Two data handling statuses come attached to the geographic controls on Claude Platform. HIPAA readiness is marked eligible. Zero data retention is marked eligible too, with the qualifier that Covered Models are subject to restrictions. The feature carrying both statuses is data residency, which governs where inference runs and where data is stored. Model choice matters as well, because only a select group of Claude models supports data residency, so a developer confirms that the chosen model is among them before sending the `inference_geo` parameter.